To see which sessions make up a group of work and how they rank by cost, a reader in a Claude Enterprise organization clicks that workstream in a smart report, where every chart responds to interaction. The list that opens gives each session's date, output type, product, and a summary one paragraph long. No summary is provided when Claude has identified a session as involving a restricted topic.